**Q: I'm new on a private equity deal team and want to try the ic-memo skill in anthropics/financial-services. What should I have ready before asking for an investment committee memo?**

The skill, part of Anthropic's valuation-reviewer agent plugin, tells Claude to collect eight inputs, either from you or from prior analysis in the same session:

- Company overview and business description
- Industry/market context
- Historical financials covering 3-5 years
- Management assessment
- Deal terms (price, structure, financing)
- Due diligence findings (commercial, financial, legal, operational)
- Value creation plan / 100-day plan
- Returns analysis (base, upside, downside)

Work already done earlier in the session counts, so an input produced there does not have to come from you again.